**After the ack call on a self-hosted work item succeeds, what comes back? How do I tell which item and environment the response is about?**

Acknowledge Work, the beta Claude API endpoint `POST /v1/environments/{environment_id}/work/{work_id}/ack`, returns a `BetaSelfHostedWork` object describing the unit of work. Three string fields identify it. The `type` field is always `"work"`. The `id` field is the work identifier, with a value such as `work_...`. The `environment_id` field holds the identifier of the environment that the work belongs to, with a value such as `env_...`. The pre-built environment worker in the SDKs and CLI normally makes this call, so you do not need to invoke it directly.